**result-so-far.md at the end of a math-proof siege run**

DIR/result-so-far.md, in the run directory of `/math-proof:siege`, is a copy of an earlier proved result, saved when the judge raises the goal. If the file exists when the run finishes, the skill has Claude tell the user three things about it. It holds the earlier result as the worker wrote it. It was checked only as far as the goal-change line recorded. And proof.md, with its Status section, supersedes it.